**A teammate says we can base64 a spreadsheet just like a PDF, swap the media type, and hand it to Claude as a `document`. True?**

No. The Claude API `document` block doesn't support every file type, and .xlsx is one of the formats it doesn't accept. The same goes for Word's .docx. The base64 form used for citations is the PDF form, with `media_type` set to `application/pdf`.

For an unsupported format, do the conversion on your side: turn the spreadsheet or Word file into plain text, then include that text directly in the message content of your request. Files that are plain text to begin with are a separate case. A .csv or .md file can also be uploaded as long as it has an explicit `text/plain` content type.